A front-end engineer opens a Claude Code usage report in her editor to see how its tables were built. She expects hand-written rows but finds one large block of JSON.

That design comes from the session-report skill in Anthropic's anthropics/claude-plugins-official repository. The skill's HTML template contains this element:

```html
<script id="report-data" type="application/json">
```

The skill tells Claude to replace the contents of that element with the full JSON produced by the bundled analyzer, `analyze-sessions.mjs`. The page's own JavaScript then reads the blob and automatically renders the hero total, all of the tables, the bars and the drill-downs. Claude does not need to write those pieces by hand, because supplying the data is enough for the template's code to draw them.